A podcast-production tool has two parts: a show-notes writer that has run on Claude Fable 5.1 for months, and a new episode planner about to be built. The developer wonders whether the older model is gone and which one the planner should use.

Claude Fable 5.1 is the previous Fable, and it is still served and selectable by id. The Python SDK can look it up:

```python
m = client.models.retrieve("claude-fable-5-1")
m.display_name
```

The show-notes writer can stay where it is. It costs $10 input and $50 output per million tokens (MTok), the same as Claude Fable 5, and batch costs $5/$25. Cache reads on Claude Fable 5.1 are $0.25/MTok (0.025x), a quarter of Claude Fable 5's price.

For new work such as the planner, prefer `claude-fable-5-2`.